**Q: I assumed Claude Tag could only touch my email and calendar inside a DM. If I run my meeting prep in my own channel so invited people can follow along, does it lose that access?**

It can still use them, with extra steps. In a channel of your own, one set up with only you and Claude Tag in it, Claude does three things to use your calendar, email or documents. It asks your permission, it accesses them as you, and it lets you preview what it will post before the post appears in the channel.

People you invite to the channel can read the posts, unlike a direct message (DM), which only you can read. The preview shows you the content before they see it.